**With Claude Desktop on our own cloud provider, who actually processes our conversations? Is Anthropic out of the picture?**

It depends on the provider you pick for Claude Desktop on 3P (Claude Desktop on a third-party provider). On Amazon Bedrock and Google Cloud, the cloud provider processes conversation data in the region or routing option your organization chooses, and the app doesn't send user data, prompts, or completions to Anthropic. Microsoft Foundry is different: there, Anthropic operates the Claude models as an independent processor for Microsoft.

The model matters too. Some models add their own data retention and data sharing requirements, so check those for the models you plan to use.